An audit of Slack history at a ferry-booking service shows that Claude followed hand-edited instructions in the customer-support channel for nine days before the next infrastructure run wiped them. The developer wants to close that gap.

Terraform can't close it alone. The channel is managed through Anthropic's Terraform provider, which calls the Claude Tag API (in beta, for Claude Enterprise organizations only) to configure Claude in Slack. Terraform works after the fact: it undoes most changes made outside Terraform, but only at the next `terraform apply`.

Claude Tag read-only mode acts earlier, stopping most manual edits before they happen. It fits the ferry team, whose goal is prevention and not later cleanup. Both mechanisms cover most edits, not all of them, so the developer shouldn't assume that either one catches every manual change.